When an agent in a Claude Managed Agents (beta) session connects to an MCP server, a matching token can be injected with no action on your part. The match is made on the server's URL, recorded in the `mcp_server_url` field that keys the credential. This is how MCP credentials work, a category spanning `mcp_oauth`, `static_bearer` and `wag`. The only other category that a vault (an end user's credential collection) supports is environment variables, typed `environment_variable`.